Automatic caching and the Claude API skill are two low-effort ways to turn on prompt caching in a Claude API integration. Prompt caching lets a repeated request prefix be read from a cache instead of processed at the full input price, and cache breakpoints mark where cached content ends. With automatic caching, the breakpoints are placed for you. The Claude API skill, which ships with Claude Code, edits an existing integration to add caching when given one prompt:

```text
/claude-api add prompt caching to this integration
```